The maintainers of the Computer Use Demo, a quickstart in Anthropic's `anthropics/claude-quickstarts` repository, assess new features under six criteria: adherence to coding standards, ease of use as a reference implementation, user experience, applicability to a wide audience of developers, minimization of third-party dependencies, and not promoting a product or service. Contributors who need clarification on the contribution policy, or who want to discuss a new feature addition, are asked to open a GitHub issue.